**Readiness Check: Five Questions for a Human-Agent Team**

Kristen Swanson of Anthropic's Education team offers five questions for teams laying a foundation in her June 24, 2026 article "Building effective human-agent teams." A "no" to any of them points to work described in the same article.

**Is the information and access that agents and humans need both public and broadly searchable?** Agents build their understanding entirely from text the team makes searchable.

**Can you write down the roster of humans and agents and say what each member owns?** One Anthropic engineering team created such rosters. It found that specific roles help humans track where responsibility lies, whether for individual tasks or for the whole team's responsibilities. Skill files defining an agent's role made specialization easy and let people across the company quickly stand up other agents of the same type. As projects grew more complex the team added agents, including a release manager agent for new software releases.

**Does every human and agent have the right tools for the job?** An agent handling data analysis might need access to BigQuery, for instance.

**Do rubrics or tests exist to verify key work products?** Anthropic found that the best long-running agents can verify their work in many ways before a human sees it. Tests cover code, while rubrics and style guides can be applied to technical docs, and most other work can be verified too.

**Is there a clear north star that everyone can reference?** A north star is an ambitious, wide-reaching goal that helps the team pick the right tasks and workstreams, and the article's third lesson uses it to make agents more proactive. At Anthropic, humans always set it, debating and documenting a goal grounded in the company's mission and business goals.